Markifact's Amazon Ads MCP is offered through Amazon Ads by Markifact, a plugin in the Claude marketplace. According to the plugin's listing, the MCP builds campaigns of three types: Sponsored Products, Sponsored Brands and Sponsored Display. It also manages four things: budgets, bids, keywords and targets. The listing attaches a condition to this work in the words "Every change waits for your approval," which means the user approves a change before it goes ahead.